A finance director at an insurance software firm is asked to fund an AI review of the company's older code. She remembers an earlier automated scanner that produced a long list of alerts, and she wants to know what staffing to plan for this time.

Anthropic's guidance "Preparing your security program for AI-accelerated offense" gives her a planning assumption. A well-structured model scan of older code typically produces fewer findings than a rollout of static application security testing (SAST), the rule-based scanning tooling that can run in a continuous integration pipeline. A higher share of the model's findings are real, however.

A shorter list therefore does not mean little work. Anthropic's advice is to budget for remediation, so she should approve engineering time to fix the bugs alongside the cost of the scan. The comparison assumes that the scan is well structured.